Separating token spend from web search and code execution spend in the legacy Claude Enterprise cost report takes one grouping parameter. Left ungrouped by component, each row's `amount` is a combined total. Grouped, rows are labeled `tokens`, `web_search` or `code_execution` in the `cost_type` field, which otherwise stays null. The endpoint, `GET /v1/organizations/analytics/cost_report`, requires a Claude Enterprise plan and the `read:analytics` scope.

```bash
curl -G https://api.anthropic.com/v1/organizations/analytics/cost_report \
    -H "Authorization: Bearer $ANTHROPIC_API_KEY" \
    -d 'starting_at=2026-09-01T00:00:00Z' \
    -d 'group_by[]=cost_type'
```